While configuring an HTTP client for a new Zoom chat bot, a backend engineer needs two addresses: the prefix for every request, and the machine-readable specification he can compare his code against.

The Zoom plugin for Claude, in Anthropic's knowledge-work-plugins repository, gives both in the chatbot.md reference of its rest-api skill. The Zoom Chatbot API uses the base URL `https://api.zoom.us/v2`. The canonical OpenAPI JSON, the official description of the API's operations, is at https://developers.zoom.us/api-hub/chatbot/methods/endpoints.json.

The base URL goes in front of each endpoint path. For the path that sends a chatbot message, the full request line becomes:

```
POST https://api.zoom.us/v2/im/chat/messages
```

If he ever doubts a path, the endpoints.json address is the canonical place to confirm it, since the plugin's reference is a mirror of that document.